The insights tools of Era Context, a personal finance plugin for Claude, number five and share the `insights__` prefix:

```
insights__analyze_spending
insights__compare_spending_periods
insights__forecast_spending
insights__get_cash_flow
insights__get_daily_financial_summary
```

Three of the names concern spending: analyzing it, comparing it across periods and forecasting it. The other two name cash flow and a daily financial summary. All five appear in the plugin's Claude marketplace listing.